Some customer-interview transcripts in a product-research tool are short and others are enormous. The developer wants to know how big a prompt is, in the units Claude actually uses, before deciding whether to split it. So far the code guesses from word counts. Requests go to Amazon Bedrock's `bedrock-runtime` endpoint, which offers the `InvokeModel` and `Converse` APIs.

Token counting replaces the guess. On `bedrock-runtime` it is provided through Amazon Bedrock's own `CountTokens` API, and the call is made with an AWS SDK. A Python project would therefore use an AWS SDK such as Boto3 for this step, even if its messages are sent with Anthropic's SDK. Availability is limited to select models, so the developer should confirm that the chosen Claude model is among them before building the splitting logic on that count.